How much did web searches add to a Claude API organization's bill? The Usage and Cost Analytics API can answer, because its cost report lists that charge on a distinct row labeled `web_search`. Code execution gets the label `code_execution`, and session usage gets `session_usage`. These labels are values of one dimension, so the read of `GET /v1/organizations/analytics/cost` has to include `group_by[]=cost_type` for the rows to be separated.